Sometimes a Go program holds its Claude API key as a string and has no `ANTHROPIC_API_KEY` environment variable to rely on. The Anthropic Go SDK accepts such a key when the client is created, which takes one extra import:

```go
import (
	"github.com/anthropics/anthropic-sdk-go/v2"
	"github.com/anthropics/anthropic-sdk-go/v2/option"
)

func main() {
	client := anthropic.NewClient(
		option.WithAPIKey("my-anthropic-api-key"),
	)
	// ...
}
```

The function doing the work is `option.WithAPIKey`. Leave it out, and the SDK looks the key up with `os.LookupEnv("ANTHROPIC_API_KEY")`.